**Q: I ran the Claude Code native install command and it's just sitting there with no progress bar. Did it freeze? How will I know it worked?**

A quiet screen is normal here, because the native install command displays no progress while it downloads Claude Code. Let it run until the installer finishes.

Then open a new terminal window, rather than reusing the old one, and check the install:

```bash
claude --version
```

A working installation prints a version number. If you get `command not found` or `not recognized` for `claude` instead, check your PATH, the list of locations where your shell looks for programs. Claude Code's guidance on verifying your PATH covers that error.